`ant beta:worker poll`, the host poller used in the MongoDB cookbook's self-hosted sandbox for Claude Managed Agents, posts a stop on a work item the moment its `--on-work` script returns, and the CLI offers no opt-out. An `--on-work` script that launches a container therefore has to block until the container exits. Starting it detached with `docker run -d` would return early, letting the poller stop the work before the container could claim it, and the `bash` tool call would never run.